Screenshots can be too small or too large for reliable clicking with the Claude 4.6 family and Claude Opus 4.7. Below 960x540, Anthropic says, so much detail disappears that small UI elements cannot be identified accurately. At the other end, unscaled images are the most frequent reason for poor click accuracy, except when they already fall under the API limits. Anthropic's "Best practices for computer and browser use with Claude" (May 13, 2026) therefore advises against both very low resolutions and unscaled native resolution.